**Q: So I've been comparing Zoom Rivet sample repos and honestly the env vars look different in each one. Which names am I supposed to go with?**

The inconsistency is real. The Rivet SDK skill in the partner-built Zoom plugin for Claude (GitHub repository anthropics/knowledge-work-plugins) notes that environment variable naming differs from one Zoom Rivet sample repository to another. Its examples of the mixed naming are `StS_*` variables, `WEBHOOK_SECRET_TOKEN`, and keys defined per module. To deal with this, the skill standardizes the names in its own file, `environment-variables.md`. When you are following the skill's guidance, that file holds its standardized set, while the names in any individual Zoom sample may follow a different convention.